To cut costs, a secondhand-bookshop marketplace wants its listing writer to run on Claude Haiku for ordinary paperbacks while rare editions stay on Claude Opus. The instructions for grading a book's condition are three lines long, and they have worked flawlessly on Opus.

Those instructions are an Agent Skill on Claude Platform, and success on one model does not settle the question for another. What works perfectly for Claude Opus, the powerful-reasoning model, might need more detail for Claude Haiku, the fast and economical one. Since this single Skill will be used across multiple models, the developer should aim for wording that works well with all of them. In practice she runs the Skill on Haiku and adds detail where the guidance proves too thin, then runs it on Opus again to confirm that it does not over-explain.